"Do we have to enable something first?" is a natural question for a Claude Enterprise team planning to charge Claude spend back to client-matter numbers. The answer is no for any eligible organization: access comes without a step to switch it on. What the team does need to confirm is eligibility itself, which a Claude Help Center article covers at https://support.claude.com/en/articles/18251257-track-spend-by-cost-code-with-project-tags under the title "Track spend by cost code with project tags". The feature in question is the Admin API for project tags, a beta that lets an organization's systems label claude.ai projects with such codes.